**Q: Does the member sign-out get its own quota, so our nightly user sync can't starve it during an emergency?**

It has no separate limit. In a Claude Enterprise organization, requests to the beta endpoint `POST /v1/organizations/users/{user_id}/sign_out` count against the rate limit that Admin API endpoints share. If a sync job's Admin API calls put the organization over that limit, a sign-out returns 429 as well.

The 429 response includes a `retry-after` header that says when to retry, so have your code read that header and wait before resending rather than guessing a delay. Resending is harmless: a repeated sign-out returns 200 even when nothing is left to end.